**Q: I have a title stretched across several merged cells and I can't get openpyxl to put text in the middle ones. Which cell am I supposed to write to?**

Write to the top-left cell of the merged range, called the anchor, and leave the rest alone. Anthropic's xlsx skill lists this among its openpyxl gotchas: the anchor is the only writable cell in a merged range. Every other cell in the range is a `MergedCell` object, and its `.value` is read-only. If a title spans `A1` through `D1`, for example, only `A1` accepts the text:

```python
sheet['A1'] = 'Revenue summary'
```